**Q: I thought the road trip planner sends every answer to its reviewer agent, but I see no thread events in the rail. Shouldn't the review always happen?**

It doesn't always happen. In this Claude Managed Agents quickstart, the planner's prompt has a "skip the review" branch that applies when the question is small enough. A missing review handoff therefore has two possible causes: that branch applied, or the planner's roster (the `multiagent` list naming the reviewer) is empty. Ask for a full multi-day itinerary, and check the roster with this command, which should show the reviewer's ID and version:

```bash
ant beta:agents retrieve --agent-id "$(jq -r '.resources["./agents/roadtrip-planner.md"].id' claude-lock.json)" --transform multiagent
```